# How an update reaches people after an organization rolls out its own Claude plugin

On a Team or Enterprise plan, an organization can deliver a plugin it built through two routes. Organization settings on claude.ai put the plugin on members' accounts, where chat and Cowork use it. Claude Code managed settings make Claude Code install it on developers' machines. Both routes can draw on one Git repository laid out as a marketplace, meaning it contains a `.claude-plugin/marketplace.json` file that lists the plugin.

Releasing a new version starts the same way on either route: someone pushes to that repository. What happens next differs.

**On claude.ai.** Organization sync, the process that brings the repository's plugins into the organization, looks at the default branch. Members keep the old version until the marketplace syncs, and two events cause a sync. An Owner can select **Re-sync**, or, when **Sync automatically** is on, a push to the default branch sets it off. No timer runs in the background, so with **Sync automatically** off, a pushed change waits until an Owner acts.

**In Claude Code.** For plugins installed through managed settings, delivery depends on auto-update. When auto-update is on for a marketplace, Claude Code refreshes that marketplace and updates the plugins it installed from there.

Who has the plugin is a separate question from which version they have. On claude.ai, administrators set a plugin's availability, such as **Installed by default** or **Required**, either for everyone or for user groups, and they control what members can add on their own.